A welcoming and respectful environment for every participant, whatever their level of experience, nationality, age, race, religion, ethnicity, disability, body size, personal appearance, gender identity and expression, or sexual identity and orientation, is the stated commitment of Anthropic's Claude for Legal project on GitHub. The pledge appears under the heading "Our commitment" in `CODE_OF_CONDUCT.md`, the Code of Conduct of the anthropics/claude-for-legal repository.